**Where exactly does `@path` get expanded in `ant`?**

*Sometimes the Anthropic CLI swaps in my file's contents and sometimes the API gets the path. I'd like the actual rule.*

The `ant` CLI expands file references in two places: a request body on stdin, and a structured flag value (a flag that takes YAML or JSON, like `--message`). There, a string starting with `@` is replaced by the named file's contents. Quote it:

```yaml
system: "@./prompt.txt"
```

Two exceptions explain what you saw. Plain scalar flags don't expand `@path` reliably, and some, such as `--system` on `beta:agents`, send it as written. Also, some nullable strings inside an object in a stdin body, such as `agent.system` on `beta:sessions create`, send the path as text.